Anyone about to publish or share a packed html-plan page should first review which files' code ended up embedded in it, according to the html-plan skill's blocks reference (anthropics/claude-plugins-community on GitHub). That list is printed at the end of packing. Two other safeguards apply during the run: files resembling secret holders are refused, and reading is confined to the `--root` folders plus the folder where the page sits. All three behaviours belong to the script `pack.mjs`.